**Cache writes at 1.25× input in an eval estimate**

Cache writes are priced at 1.25× the model's input price when costing an eval run on Claude. They are one of several token categories in `usage`, the token data recorded for each case, and all of the categories must be priced. Base input and output tokens use the model's listed rates. Cache reads have a rate of their own that differs by model, so no single figure applies to all models.